**`policyHelper` output is validated strictly**

A `policyHelper` is an executable, named by an MDM policy or managed settings file, that Claude Code runs at startup to compute managed settings. The `managedSettings` object it emits gets stricter treatment than other managed sources. Claude Code makes the same repairs to individual entries, such as skipping one invalid permission rule, but any schema violation that survives those repairs fails the whole helper run. At startup Claude Code then refuses to start, just as it does when the helper exits non-zero.